**An empty `input` is normal for an advisor call**

Seeing a tool call with nothing in `input` can look like a bug, but one Claude API call is built that way. When an executor model wants guidance from a more intelligent advisor model, it only needs to mark the moment, because the server provides the context. The executor picks that moment itself after you list the tool in `tools`. In the response, the call shows up as a `server_tool_use` block with `name: "advisor"`, the signal of the beta advisor tool.